**Fix all** appears on a review's line in Claude Science, and selecting it on the latest review has Claude fix what that review found. The line sits under Claude's answer and shows the progress and ending of an auto-review, the check Claude runs after finishing an analysis in which it ran code. The control matters because Claude doesn't fix what a review finds if the user sends a message while that review is running. Fixes count toward usage.